A data analyst who is new to app development tries to let Claude on Amazon Bedrock fetch today's sales totals. He follows the conversation step by step, starting with the first message to Claude, and finds himself jumping between parts of the code that he has not written yet.

His confusion is a known part of learning tool use, the feature that connects Claude to external data sources. The implementation does not follow the order of the conceptual flow of initial request, tool request, data retrieval and final response. Each step requires specific code components, which are built in a different order than they execute. The tool function runs third, after the JSON schema and the ToolUse part, yet developers often write it first. Keeping the four-step flow at hand shows him which piece he is currently building.